**Q: Our service hands out internal credentials to Claude Code sessions running in our self-hosted environment. Right now we only log who the creator was. Is that enough to trace what happened later?**

Logging the creator alone doesn't tell you which session acted. Audit as the session: when you exchange the `CLAUDE_CODE_SESSION_ACCESS_TOKEN` JWT for credentials, record two more claims alongside the creator identity. `ccr:session_id` is the session ID in `cse_...` form, and `jti` is the unique token identifier. With both stored, you can trace an action back to a specific session.

In Python with PyJWT, where `payload` is the result of a verified `jwt.decode` call:

```python
act = payload.get("act") or {}
record = {
    "session_id": payload["ccr:session_id"],
    "jti": payload["jti"],
    "creator_sub": act.get("sub"),
}
```

Self-hosted environments are in public beta on Team and Enterprise plans.